`forceLoginOrgUUID` is a list of organization IDs in a device profile. In third-party (3P) deployments, Claude Desktop v4.16336.0 (2026-11-03) began writing a warning to the app's log and diagnostic report when the organization of a Claude Console sign-in is missing from that list. The release notes said that a coming release would allow only listed organizations, and advised adding the Console organization's ID to the list right away.